`/workspace` volumes that belong to deleted sessions, or to sessions lost in a restore, can be removed for good by the upgrade itself. The warning applies to self-hosted Claude Managed Agents on Kubernetes when the starting release is 0.16.0 or earlier. Because the deletion is permanent, identify the files that you want from those volumes and copy them out while the old release is still running.